A climbing gym's membership assistant has three identical Claude agents in its workspace, one for each teammate who cloned the repository and ran `ant apply`. The cause is a `.gitignore` pattern that excludes every file ending in `lock.json`.

`ant apply`, the CLI command (version 1.30.0 or later) that creates and updates Claude API resources from files, writes a lockfile named `claude-lock.json`. The lockfile records the ID of the resource that each file created. A run that can't find it, whether on a laptop or in CI, has no record of earlier resources, so it creates them again instead of updating them.

The team should remove the ignore rule and commit one lockfile alongside the resource files. Location matters too: the first run writes `claude-lock.json` in the directory the command is run from, so it should be run from the repository root.